An archived Workspace does not show up in a plain call to the Claude API's List Workspaces endpoint, `GET /v1/organizations/workspaces`. Someone looking for a Workspace that has since been archived has to opt in to seeing it. The switch is the boolean query parameter `include_archived`, which is false when left unspecified and must be sent as true for archived Workspaces to be returned.